An infrastructure engineer at a game studio maintains a self-hosted pool of runners and wants to confirm which Slack workspaces have Claude's sessions pointed at it.

The Claude Tag setting to read is `environment_id`, a string under each item's `settings` in the `anthropic_beta_claude_tag_slack_workspaces` data source of the Anthropic Terraform provider (public beta). It holds one of two kinds of identifier, and the prefix tells them apart. A value starting with `env_` is the environment Claude's sessions run in. A value starting with `ccpool_` is the identifier of a self-hosted runner pool.

The nearest settings level that sets it decides, where a level is a place such as the organization's Slack defaults or the workspace. By default `settings` holds only what each workspace itself stores, so he adds `include_inherited = true` to see what applies, then looks for `ccpool_` values.